**As an admin I've restricted plugin marketplaces, but couldn't developers just load a plugin from the Claude Code command line?**

They could, for a single run, unless you turn on `disableSideloadFlags`. This setting rejects the `--plugin-dir`, `--plugin-url`, `--agents`, and `--mcp-config` CLI flags, which users could otherwise pass to bypass the plugin marketplace allowlist. It works only in managed settings, is a Boolean defaulting to `false`, and requires Claude Code v2.1.193 or later. In `managed-settings.json`:

```json
{
  "disableSideloadFlags": true
}
```

Claude Code then exits at startup with an error naming the flags. There are exceptions. The managed `allowedMcpConfigFlagServers` setting can permit specific servers, and a `--mcp-config` made up entirely of in-process `type: "sdk"` entries is still accepted. Cloud sessions still start and ignore server-delivered `--mcp-config` entries, apart from a few exempt ones.